**Q: Agent monitoring: what should get logged, and how seriously should odd behavior be taken?**

Anthropic's webinar "How Anthropic secures its agents" answers both parts under "See what your agents do." On logging, it recommends sending every agent action to the organization's SIEM (security information and event management system). On odd behavior, it recommends treating unusual agent behavior as insider risk. Monitoring is one of the three layers that Anthropic says it stacks to secure agents, alongside the model and its safeguards and the controls that the user runs.